**The type behind `"project"`, `"user"` and `"local"`**

Three strings, `"project"`, `"user"` and `"local"`, form a closed set of configuration scopes in one type of the Claude Agent SDK for TypeScript. A variable declared with that type accepts any one of the three and nothing else. The SDK calls the type `ConfigScope`, and a declaration that uses it looks like the following line.

```typescript
const scope: ConfigScope = "project";
```